# Go-live checklist for an Inference hooks AI security server

Before an Owner or Primary owner turns on **Enforce verdicts** in claude.ai, the developer can walk through the items below. They apply to Inference hooks for Claude Enterprise organizations, where developing an integration means building the AI security server: the service that returns allow or deny for checked content.

**Hosting.** The endpoint is an `https://` URL on port 443, on a publicly routable host, reachable without redirects. Reverse-tunnel hosts such as ngrok are blocked by Anthropic's network policy, so testing happens on a domain the team controls.

**Schemas.** Inference hooks fix the shape of both messages. Confirm that the server parses the defined request schema and replies in the defined verdict schema.

**Signatures.** Incoming requests are signed, and verifying them is part of the build. Rehearse **Rotate secret**: rotation is an immediate cutover, the new secret is revealed once, and no request is signed with both secrets. Requests signed with the previous secret can still arrive briefly afterward.

**Operational semantics.** The build also has to respect how Inference hooks behave at run time. Sustained failures attributable to the server trip a circuit breaker. Starting 3 minutes after a trip, Anthropic sends a background test request at most about once per minute, and a valid verdict resets the breaker. Changing any Inference hooks setting after the trip, including rotating the secret, ends those automatic checks. The breaker is then reset by turning **Enforce verdicts** back on.

**File checks (beta).** Inference hooks can also check uploaded files, and this capability is still in beta. Failed file checks count toward the same breaker, and an HTTP `413` response is a failure. With **Send file content** on, accept the full request size or lower **Largest file size (MB)**. A server that handles only files must still answer the recovery test request, which is a prompt.